Marcus, a data analyst at a logistics firm, has inherited a Grafana dashboard that a former colleague built. He needs to learn which queries sit behind its charts, capture its state for a meeting, and make a place to keep his own work.

For tasks like these, the Grafana MCP Server in the Claude marketplace on claude.com lists five relevant tools. Two concern dashboards: `get_dashboard_by_uid`, whose name points to fetching a dashboard by its UID, and `get_dashboard_panel_queries`, named for the queries behind a dashboard's panels. One concerns folders: `create_folder`. The remaining pair, `create_snapshot` and `delete_snapshot`, deals with snapshots, so the list has a tool for making one and a tool for removing one.

Dashboards are the first thing that the plugin's description says it gives access to. Marcus adds it by choosing "Add to Claude" on its listing.